`enabled`, spelled `Enabled` in C# and Go, is the Claude Tag setting that turns Claude on or off in a Slack channel. A channel update in the Claude Tag API (beta, Claude Enterprise organizations only) carries the channel's `slch_` ID plus just the settings being changed. This Python request turns Claude off, and everything else on the channel keeps its value:

```python
client = anthropic.Anthropic()

channel = client.beta.organization.claude_tag.slack_channels.update(
    "slch_011CZkZmRt4vNq8sHbYw2KdX",
    settings={"enabled": False},
)

print(channel.settings.enabled)
```